**Sensitive actions in the Claude Admin API: what they are and where they live**

The Claude Admin API singles out a group of requests, made in a Claude Console organization, as sensitive actions. A request belongs to the group when it can alter who has access, reduce the organization's protections, or move its data. The credential to use for them is an access token carrying the `org:admin` scope. Such a token has a short life, so a leaked copy does limited damage.

Almost every sensitive action has a path beneath `https://api.anthropic.com/v1/organizations`. A shorthand path such as `POST /invites` therefore expands to `POST https://api.anthropic.com/v1/organizations/invites`. A single request falls outside that prefix: the data controls request for one user profile, which is under `/v1/user_profiles`.

Organization membership gives the plainest examples, because each of these requests changes who has access:

- `POST /v1/organizations/invites` invites someone.
- `POST /v1/organizations/users/{user_id}` changes a member's role.
- `DELETE /v1/organizations/users/{user_id}` removes a member.

Requests that affect protection or monitoring form another group. `POST /v1/organizations/ip_allowlist` replaces the IP allowlist, and `POST /v1/organizations/compliance_settings` switches the Compliance API on or off. Both call for the same `org:admin` access token as the membership requests. The Compliance API request is sensitive in either direction, so enabling it counts just as disabling it does.